Three teachers planning a science fair chat in a group direct message in Slack. Their school's technology lead, Nadia, tries to give that conversation the same Claude access as the staff room and gets a 400 error. She then plans to use a brand-new channel instead.

Two rules of Attach Bundle in the beta Claude Tag organization API apply here. A Bundle is a set of grants, attached to a Slack channel or workspace with:

```
POST /v1/organizations/claude_tag/bundles/{bundle_id}/targets
```

First, a group direct message takes no Bundle, and the request returns 400, which explains her error. Second, the target channel or workspace must already be set up, because attaching never sets a channel up. Nadia's new channel has to be set up before she sends the attach request; the request will not do that step for her.